**The `anthropic::platforms` module in the Claude API Rust SDK**

`anthropic::platforms` holds the cloud platform clients of the Claude API Rust SDK. Every supported platform has its own client there, along with a Cargo feature. Amazon Bedrock, for instance, uses the `bedrock` feature. To see how a given platform is set up, open `src/platforms/<module>/mod.rs` in the crate's source, which is under `~/.cargo/registry/src/` once the crate is installed.

```bash
cargo add anthropic --features bedrock
```